The evaluator-optimizer pattern, a workflow pattern for apps built with the Claude API, includes a feedback loop between its two roles. The producer creates output from input, and the grader evaluates it against some criteria. If the grader doesn't accept the output, feedback goes back to the producer for improvement. The cycle repeats until the grader accepts the output.